**I have a few command hooks and a local MCP server wired into Claude Code. Once Bash sandboxing is on, are they restricted like Claude's shell commands?**

They aren't. Command hooks and local MCP servers run outside the sandbox and have the same access you have. Turning on Bash sandboxing puts no limit on the files they change or the servers they reach.

Claude Code's sandbox covers commands from the Bash, PowerShell, and Monitor tools, along with the programs those commands start. Commands that you exclude from the sandbox are another exception and run outside it. To limit what Claude Code itself can reach, run it in a container or virtual machine.